Should a script give up when its attempt to sign out a Claude Enterprise member fails? That depends on the status code. On a 503, the script resends the request and continues until a 200 comes back. A 400 carrying `cannot_sign_out_primary_owner` is a separate outcome and needs its own branch, outside the retry loop. Both responses can come from the Admin API's beta endpoint for signing a member out everywhere without removing them, `POST /v1/organizations/users/{user_id}/sign_out`, where `user_id` is the member's `id` from an email lookup.